**Finding files with missing contents after a restore**

*After restoring a backup of self-hosted Claude Managed Agents, is there a way to see which Files API files have lost their contents? I'd rather not try downloading each one.*

Yes. When the restored deployment uses the Files API, run this audit, which lists the files whose contents are gone:

```bash
cma-server files audit
```

For how to invoke it in your deployment, follow the documentation in the new release's archive. In a rollback, that means the release you upgraded to, even though you are now running the old one. If you restored without changing releases, "old" and "new" both mean the release you run. The audit is one of the checks for returning the deployment to service, and deployments that don't use the Files API can skip it.